Offline access is the approval that lets an app keep its access after a user signs in with Claude, and it is what the app asks for again to recover from `invalid_grant`. When a refresh in Sign in with Claude (beta) fails with that error, the app sends the user through a new sign-in with offline access. One caution applies to apps that keep tokens on each device: the user should start this sign-in, because it ends their tokens on other devices.